A backend that needs to know when an agent's batch of document reviews has finished can't wait for a webhook callback if that batch is a dynamic workflow run in Claude Managed Agents (beta). Run events aren't delivered that way. The backend either keeps reading the primary thread's stream or lists the session's events, and looks for the types that begin with `workflow_run.`. For completion, the one to find is `workflow_run.status_ended`, always the last status event of a run.